The contact-research skill in the partner-built Common Room plugin (anthropics/knowledge-work-plugins) limits when Claude may interpret a contact. In its words, "Conversation starters, persona inferences and engagement assessments need real signals; don't produce them from sparse data or Prospector." Sparse data means a thin record, such as only a name, title, email and tags. Prospector is the lookup for people outside the workspace, and it has no activity, scores or Spark research.